**Got a 503 from a plugin list while our encryption key was disabled**

*I'm new to the Plugins API on Claude Enterprise. A colleague told me lists keep working when the customer-managed encryption key is unavailable, yet mine returned `503`. Was she wrong?*

She described the usual case. Reads and lists normally succeed while the key is unavailable, with five encrypted fields (`display_name`, `description`, `manifest_version`, `release_notes`, `components`) set to `null`. They can also return `503`, which is what you saw.

The same holds for the other affected requests. Archive downloads, plugin creates, version creates, and served-version changes return `400` with `cmek_key_disabled` or `cmek_key_network_blocked`, and library-marketplace deletes can return `400 cmek_key_disabled`. Any of them can answer with `503` too, so write your error handling to expect both statuses.